**Updating versus replacing a `wag` credential**

An update to a `wag` credential, the vault entry for workload authorization grants (beta) in Claude Managed Agents, can touch two fields: `display_name` and `metadata`. C# and Go spell them `DisplayName` and `Metadata`, and Java and PHP use `displayName`. Everything inside `auth` (`Auth` in C# and Go) is immutable. Altering one of those fields takes three actions in order: record the current values, archive or delete the credential, and create a new one.